A cloud administrator at a conference organizer serves the event's webinar page through AWS CloudFront. Attendees join Zoom in the browser, and the organizers have asked for the sharpest picture attendees can get.

In the Zoom Meeting SDK Web, 1080p video for webinar attendees requires SharedArrayBuffer, a web API that enables shared memory in JavaScript. SharedArrayBuffer requires cross-origin isolation. The Zoom plugin in Anthropic's knowledge-work-plugins repository sets this up on CloudFront with a Response Headers Policy, in three steps:

1. Go to CloudFront > Policies > Response headers.
2. Create a custom policy with `Cross-Origin-Opener-Policy: same-origin` and `Cross-Origin-Embedder-Policy: require-corp`.
3. Attach the policy to the distribution.

These are the two headers of the method that the plugin's reference recommends for production. The same reference cautions that they may break third-party iframes or content without CORS headers.